Ravi runs developer tooling at a small game studio. People answer his Claude Code setup command's prompts with settings that clash, and they find out only later. He wants the command to catch problems and let the user decide what to do. The Validation Loop, an advanced pattern in the interactive-commands reference of the plugin-dev command-development skill (anthropics/claude-plugins-official), has this shape. Its example frontmatter is `allowed-tools: AskUserQuestion, Bash`. The slash command collects settings with AskUserQuestion, the tool for asking the user questions, and then checks whether required dependencies are available, whether the settings are compatible with each other and whether any conflicts exist. If validation fails, it shows the errors and asks:

```markdown
Question: "Configuration has issues. What would you like to do?"
Header: "Next step"
Options:
  - Fix (Adjust settings to resolve issues)
  - Override (Proceed despite warnings)
  - Cancel (Abort setup)
```

Depending on the answer, the command retries, proceeds or exits.